**Q: We run the Claude apps gateway. Can I use `forceLoginOrgUUID` to control who signs in to Claude Code through it?**

That setting doesn't apply to gateway sign-in. The Claude apps gateway is self-hosted, signs developers in with your identity provider, and doesn't authenticate against an Anthropic organization, so there's no organization for Claude Code to check. Restrict access in the gateway's identity provider instead.

`forceLoginMethod` plays a different role here too. Setting `forceLoginMethod: "gateway"` selects the gateway sign-in rather than restricting it. In a gateway deployment, keep both `forceLoginMethod` and `forceLoginOrgUUID` out of the settings that the gateway serves, and deploy login keys through your device management tooling.